**Q: My agent in the workshop's SRE exercise concluded that the checkout errors "could be many things." Isn't that the responsible answer to an ambiguous incident?**

Not in this exercise. The checkout incident in the SRE agent breakout of Anthropic's `agent-sdk-workshop` is designed to be solvable. The intended path runs deploy → error spike → runbook RB-001 → rollback recommendation. A deploy went out, errors rose afterward, RB-001 matches the situation, and the advice that follows is to roll back.

The exercise tests the system prompt, meaning the standing instructions given to the agent. A good prompt gets the agent to find that path and commit to it. An answer of "could be many things" is the hedging outcome, and it signals that the prompt needs work.